The voice profile, kept in `shared/voice-profile.md`, records how a business owner writes. In the worked example of the social-content-engine skill from Anthropic's small-business plugin, Claude anchors on it before each caption, not just the first. For the sample company Okonkwo Mechanical, it calls for short sentences and contractions, and the captions avoid the owner's never-do list: "reach out," "we're excited" and "solutions." The example's email row, a Jul 11 service-plan renewal notice, is written as text only, with no Canva design.